A solo developer of a language-tutoring app has a set of graded test conversations and no time to try every combination of model and settings by hand. The `hillclimb` command of the claude-api skill runs that search in Claude Code:

```
/claude-api hillclimb
```

As Anthropic describes it in "Reducing cost and improving performance with Claude Platform," the command is an iterative search over cost and performance across models and effort levels, effort being how hard Claude works. It needs an evaluation. Claude splits the evaluation into train and test sets, then proposes changes to the application that aim to reduce cost while maintaining baseline performance. It reads the failing train cases to guide the search and fix what it finds. The final configuration is scored on the held-out test set, which the search never saw.